Dmitri is adding a usage meter to a language-practice app that streams replies from the Claude Messages API. His draft adds each reported token count to a running sum, and a colleague reviewing the code doubts that this is right.

The colleague has a point. The counts in the `usage` object of a `message_delta` stream event are cumulative, meaning each is a total so far, so adding successive values would count tokens twice. Four counts work this way: `output_tokens`, plus `input_tokens`, `cache_creation_input_tokens` and `cache_read_input_tokens`. Those three input counts can each be null. The same object also includes `output_tokens_details` and `server_tool_use`, both nullable.

Dmitri changes his Python to overwrite the value:

```python
if event["type"] == "message_delta":
    output_total = event["usage"]["output_tokens"]
```

He handles the input counts the same way, keeping a new value only when it is not null.